Wanjiru is debugging a build with Claude Code, and after several large logs and file reads the session gets summarized sooner than she expected. She wants to know what took up the room.

The space in question is the context window, the working memory for a Claude Code session. It holds conversation history, file contents, and command outputs. It also holds CLAUDE.md (instructions she writes), auto memory (notes Claude writes for itself), loaded skills, and system instructions. As she works, it fills up until compaction summarizes it.

To see what's using space, she runs:

```
/context
```

Since command outputs and file contents both count, her build logs and the files Claude read were sharing that space with the conversation itself.